An event planning app runs a Claude Fable 5 agent for hours in the background. Midway, the user needs a drafted invitation word for word while the agent keeps working.

A client-side send-to-user tool fits long, asynchronous agents like this one. It delivers messages verbatim without ending the agent's turn:

```json
{
  "name": "send_to_user",
  "description": "Display a message directly to the user. Use this for progress updates, partial results, or content the user must see exactly as written before the task finishes.",
  "input_schema": {
    "type": "object",
    "properties": {
      "message": {
        "type": "string",
        "description": "The content to display to the user."
      }
    },
    "required": ["message"]
  }
}
```

When Claude calls it, the app renders the input in its UI and returns a simple acknowledgement as the tool result. Tool inputs are never summarized, so the invitation arrives intact. Claude Fable 5 rarely calls the tool without a system prompt instruction, so the developer adds one that limits it to user-facing content.